**Q: I've been running Claude Managed Agents for a while and I'm curious about the auto permission policy, where the server decides on tool calls. My understanding is that I can still see how it judged each call. Is that correct?**

That's correct. Anthropic's September 10, 2026 changelog says that with the auto permission policy, tool use events report how each call was evaluated. The policy has the server assess every agent or MCP tool call and then run it, deny it, or pause it for your approval. The tool use events are where that evaluation is reported for each call, so look there when you want to know how the server treated a particular one.